A conference app built in C# uploaded its agenda PDF to Claude with a one-day lifetime. The organizers then extended the event to three days, and the developer went looking for a call that pushes the end date back on the existing upload.

The Claude Files API does not allow that. A file's expiry is set at upload, through `ExpiresInSeconds` on `FileUploadParams` in the Anthropic C# SDK, and it can't be changed later. The clock runs from the moment of upload, and once the file has expired, any message that references it fails.

The developer can upload the agenda again through `client.Files.Upload` (SDK 12.41.0 or later, no beta header) with a value that covers the whole event, such as `ExpiresInSeconds = 259200` for three days, and use the new file's ID. Allowed values run from 3,600 to 7,776,000 seconds.